**The `--dangerously-skip-permissions` flag**

`--dangerously-skip-permissions` is a Claude Code flag that bypasses permission checks, the approvals normally requested for every file write and bash command. Some developers choose to use it. Anthropic warns, in its March 24, 2026 announcement of auto mode, that skipping permissions can result in dangerous and destructive outcomes and should not be used outside of isolated environments.